**Q: Prompt caching vs. cache diagnostics in the Claude API: do I pick one?**

They aren't alternatives; they are companions. Prompt caching is the caching feature itself, and you use it through `cache_control`. Its page is `https://platform.claude.com/docs/en/build-with-claude/prompt-caching.md`. Cache diagnostics is the troubleshooting side: it helps you find out why a request missed the prompt cache. Its page is `https://platform.claude.com/docs/en/build-with-claude/cache-diagnostics.md`, which also covers any beta header the feature needs, so check that point before trying it. A typical sequence is to set up caching with `cache_control` first, then turn to cache diagnostics when a request misses and you want to know the reason.